A librarian who codes in Python wants to catalogue online articles by title, author and topic with Claude on Amazon Bedrock. He would like a proven wording to start from.

The "Claude with Amazon Bedrock" course gives an example prompt for flexible extraction, in which a generic tool called `to_json` accepts any object and the prompt defines the fields:

```
Analyze the article below and extract key data. Then call the to_json tool.

<article_text>
{result["text"]}
</article_text>

When you call to_json, pass in the following structure:
{{
    "title": str # title of the article,
    "author": str # author of the article,
    "topics": List[str] # List of topics mentioned in the article
}}
```

The opening line states the task and names the tool. The article is inserted as `{result["text"]}` inside `<article_text>` tags. The closing part lists the structure with each field on its own line.